`BAGGAGE` is an environment variable that the Anthropic CLI (`ant`) began reading in version 2.9.0 (2026-11-10) as its source of OpenTelemetry baggage. While tracing was on, API requests sent its value in the `baggage` header, in the same way that they continued the trace in `TRACEPARENT`. Tracing itself, added in 1.41.0, was off unless `OTEL_EXPORTER_OTLP_ENDPOINT` or `OTEL_EXPORTER_OTLP_TRACES_ENDPOINT` was set.

```sh
export OTEL_EXPORTER_OTLP_ENDPOINT=<endpoint>
export BAGGAGE=<baggage>
```